**Q: Claude Opus 5 already passes nearly all of our coding tasks. If accuracy has little room to improve, what would upgrading to Claude Opus 5.5 get us?**

Cheaper attempts, potentially. When the older model already solves most tasks, the pass rate barely moves, so the cost of each attempt determines how much an upgrade saves.

Anthropic measured such a case on its SWE-bench Pro subset, a coding benchmark where an agent works alone on one written task and tests check the result. Claude Opus 5 at its default effort, `high`, solved 91.9% of tasks. Claude Opus 5.5 at its default, `medium`, solved 92.8%. Those scores are about the same, yet Opus 5.5 cost 78% less per solved task. Your saving depends on your work, so measure both models on your tasks.